Hannah, the CTO of a small fintech startup, has been scanning git history by hand to estimate how much shipped work came through Claude Code. She cannot reliably tell which commits count.

The Claude Code Usage Report measures this directly. It is a beta Claude API endpoint, `GET /v1/organizations/usage_report/claude_code`, and each daily record has a `core_metrics` object:

```json
"core_metrics": {
  "commits_by_claude_code": 8,
  "lines_of_code": {"added": 342, "removed": 128},
  "num_sessions": 15,
  "pull_requests_by_claude_code": 2
}
```

`commits_by_claude_code` counts git commits created through Claude Code's commit functionality, and `pull_requests_by_claude_code` counts pull requests created through its PR functionality. `num_sessions` is the number of distinct Claude Code sessions started by the record's actor, meaning the user or API key. Under `lines_of_code`, `added` and `removed` total the lines that Claude Code added and removed across all files.